A feature rated "Yes (qualified)" for zero data retention (ZDR) in the Claude API's feature eligibility table can be used under a Legacy ZDR arrangement. The qualifier means that a minimal, documented set of technical data is retained, while your prompts and Claude's outputs are not. Structured outputs is one case: only the JSON schema is cached, for up to 24 hours since last use.